**Q: With the profile read grant in Anthropic Sandbox Runtime (srt) on Windows, is there a warning I really have to act on?**

One case calls for action in srt's Windows support (alpha): a protected path, meaning a store of credentials, keys or tokens on the exclusion list, that is readable through an access-list entry srt itself wrote. It arises in two ways. In the first, the path carries an allow from an earlier run, is on the exclusion list now because the built-in list grew or you added an exclusion, and its access list can no longer be written. In the second, a directory was granted whole, something beneath it later became an exclusion, and the directory cannot be rewritten.